# Many Tool Calls in One Response: Programmatic Tool Calling on the Claude API

Programmatic tool calling (PTC) lets Claude write code that invokes tools from inside the code execution environment, so that each invocation doesn't need a round-trip through the model. One consequence is that a single API response can hold a whole batch of tool calls. The Claude Cookbook PTC tutorial, published November 24, 2025, showed this with a mock team expense API, the Anthropic Python SDK (0.72 or later) and the model `claude-sonnet-4-6`.

After fetching the engineering roster, the Python code that `claude-sonnet-4-6` wrote requested every member's third-quarter expenses in parallel:

```python
expense_tasks = [
    get_expenses({'employee_id': member['id'], 'quarter': 'Q3'})
    for member in team_members
]

expenses_results = await asyncio.gather(*expense_tasks)
```

The client did not receive these requests one at a time. They arrived together in the second API response of the run, which contained eight `tool_use` blocks for `get_expenses`, covering employees ENG001 through ENG008.

PTC changes who issues a call, but it leaves execution with the client. The response carrying the eight calls had the stop reason `tool_use`, which meant that the application had to run `get_expenses` itself for each block and send the results back.

Token usage on that response was also notable. It held nothing except the eight calls from the code execution environment, and it reported 0 input tokens, 0 output tokens and 0 total tokens. The response before it, in which `claude-sonnet-4-6` wrote the code, had reported 4,134 input and 539 output tokens. These figures describe that one example run.